# Decision guide: `disableAutoMode` or `useAutoModeDuringPlan`

Two Claude Code settings limit auto mode, the permission mode in which a classifier blocks or allows what Claude does. They answer different questions.

**Should anyone use auto mode at all?** If the answer is no, set `disableAutoMode`. Auto mode disappears from the `Shift+Tab` cycle, and a session headed for auto mode lands in `default`, whether the request came from `--permission-mode auto`, a settings file or the built-in default. All four settings files accept the key. An administrator enforcing the choice across an organization uses managed settings, where users have no way to override it.

**Should the classifier review shell commands in plan mode?** That is the job of the Boolean `useAutoModeDuringPlan`, labeled **Use auto mode during plan** in `/config`. At `true`, which is the default and behaves the same as unset, the classifier can review shell commands during planning when auto mode is available. Choose `false` to get a permission prompt for each command outside the built-in read-only set.

```json
{
  "useAutoModeDuringPlan": false
}
```

**Where should that `false` go?** The key's scope is user, local or managed settings, which leaves out the project file `.claude/settings.json`.

- In managed settings or `--settings`, `false` turns the classifier review off.
- In a user or local file, `false` can turn it off too, unless you exclude that file with an option such as `--setting-sources`. Ignoring an excluded file requires Claude Code v2.1.314 or later.
- Cloud sessions can ignore a `false` found in a user or local file.